**What's inside the actor objects on Claude Enterprise increase requests, and can I count on those fields being usable?**

Not always. The Claude Enterprise Admin API (public beta, Enterprise plans with usage credits enabled) has two actor types.

A `user_actor` is a person. It carries `user_id`, the same value that the `actor_ids[]` filter accepts, along with `name` and `email_address`. `name` is `null` if the account was deleted or the user never set a name, and `email_address` is `null` if the account was deleted.

A `scoped_api_key_actor` is an API key, identified by `scoped_api_key_id` with the prefix `apikey_`. That key may since have been deleted or revoked. Treat the ID as a historical reference, and write your client to tolerate a failed lookup.